A CloudFormation stack that set up a customer-owned Amazon S3 bucket for Enterprise Frontier Safeguards (EFS, in beta) should be left alone when Anthropic's access to the bucket gets removed. The IAM roles have to be restored exactly as they were. With CloudFormation, don't delete the stack, don't update it, and don't create a second stack for the same bucket. Contact your Anthropic account team at once instead.